Reviewers at a home-repair advice service occasionally open a flagged message and see an empty box, with no hint of what went wrong. The developer wants to show them a reason and a next step.

The Safety Cases API supplies the reason. When Anthropic can't return a flagged message's text, `details.content` is `null`, and `details.model` can be `null` too. The field `details.content_unavailable_reason.type` then holds one of two values. `not_captured` means that no copy was stored, and `stored_copy_unavailable` means that Anthropic can't return the stored copy.

In Python, with the parsed response in `message`:

```python
details = message["details"]
if details["content"] is None:
    print(details["content_unavailable_reason"]["type"])
```

The next step is to investigate the message with the service's own logs, so the panel links reviewers to the log entry for that message ID.